A bicycle repair shop has three people answering customers. One watches the chat box on the shop's website, another checks Instagram, and the third handles email. Devon, the manager, wants all three to work from the same place so that nobody has to hop between apps.

The Chatway customer support plugin in the Claude marketplace addresses this problem. According to its listing, users can reply to customers across five channels in one shared inbox:

- website live chat
- WhatsApp Business
- Facebook Messenger
- Instagram DMs (direct messages)
- email

All three channels that the shop uses now are on that list. If the shop later starts taking messages through WhatsApp Business or Facebook Messenger, the listing names those as channels of the same shared inbox.